**Messages beyond the five core types (Claude Agent SDK)**

A handler written for `SystemMessage`, `AssistantMessage`, `UserMessage`, `StreamEvent` and `ResultMessage` may still meet messages that match none of them, for instance a report of rate-limit status or a task notification. This happens in the Claude Agent SDK for Python as well as for TypeScript. The agent loop does not depend on such messages, so an application can run an agent without acting on them. They are known as observability events.